A hotel-booking assistant runs on Claude Platform on AWS, with workspaces in two regions. The developer pulls one usage report, and the total looks far too small for the number of guests served.

The report is incomplete by design. On Claude Platform on AWS, each request to the Usage and Cost Analytics API covers the workspaces of one region only. A single read leaves the other region's traffic out.

To build a full profile, the developer checks which regions the application code uses, queries every one of them and adds the results up. This holds for token counts from `GET /v1/organizations/analytics/usage` and for costs from `GET /v1/organizations/analytics/cost`, where `amount` is in cents. With two regions in use, that means two reads of each endpoint.